**Email reply: where can we run structured outputs?**

Hi Tomasz,

You asked which platforms and Claude 5-generation models support structured outputs, Claude's pair of features for schema-following results: JSON outputs (`output_config.format`) for the format of the response, and strict tool use (`strict: true` on a tool) for validated tool names and inputs.

**Platforms.** The status is stable on all seven:

- Claude API
- Claude Platform on AWS
- Amazon Bedrock
- Amazon Bedrock (bedrock-runtime)
- Microsoft Foundry
- Claude Models on Google Cloud (Anthropic managed)
- Claude Models on Google Cloud (Google managed)

**Models.** Grouped by family, and leaving aside the supported 4-series models:

- Opus: `claude-opus-5-6`, `claude-opus-5-5`, `claude-opus-5`
- Sonnet: `claude-sonnet-5-6`, `claude-sonnet-5-5`, `claude-sonnet-5`
- Haiku: `claude-haiku-5-5`
- Fable: `claude-fable-5-2`, `claude-fable-5-1`, `claude-fable-5`
- Mythos: `claude-mythos-5-2`, `claude-mythos-5-1`, `claude-mythos-5`, `claude-mythos-preview`

Anthropic keeps separate structured outputs guidance for Claude 5.5 and earlier models, so consult it if you choose one of those.

**What is kept.** For Zero Data Retention (ZDR), the eligibility of structured outputs is listed as "qualified", with restrictions that apply to Covered Models. Neither the prompts nor Claude's outputs get stored. The one cached item is the JSON schema, held for up to 24 hours counted from its most recent use. Tools marked `strict: true` fall under the same terms, because strict tool use relies on the same grammar pipeline.

Best,
Ingrid